Shared text editors and whiteboards in a Zoom App call for conflict-free resolution when several meeting participants edit together. For that case the Zoom plugin's guide to Collaborate mode imports `yjs` and `y-webrtc`, builds a `Y.Doc`, and hands it to a `WebrtcProvider` along with the meeting UUID (the room name) and the URL of a `signaling` server. The guide lists this as Pattern 3, CRDT with Y.js:

```javascript
import * as Y from 'yjs';
import { WebrtcProvider } from 'y-webrtc';

// Use meeting UUID as room name
const meetingUUID = await zoomSdk.getMeetingUUID();

const ydoc = new Y.Doc();
const provider = new WebrtcProvider(meetingUUID.meetingUUID, ydoc, {
  signaling: ['wss://your-signaling-server.com']
});
```